**Reserved `_meta` prefixes in MCP**

A reserved prefix, in the `_meta` metadata keys of the Model Context Protocol (MCP) 2026-07-28, is any prefix whose second label is `modelcontextprotocol` or `mcp`. A prefix is the series of dot-separated labels that ends in a slash at the start of a key. Reserved prefixes are set aside for MCP use.

```text
io.modelcontextprotocol/         reserved
dev.mcp/                         reserved
org.modelcontextprotocol.api/    reserved
com.mcp.tools/                   reserved
com.example.mcp/                 not reserved
```

The last one stays available because its second label is `example`.